An engineer maintaining an online bookshop wants one agent that has Anthropic's ready-made tools and can also call the shop's lint script. She is unsure whether both kinds fit on one agent, and where the approval setting goes.

They fit together. In Claude Managed Agents (beta `managed-agents-2026-04-01`), the `tools` array of a raw HTTP `POST /v1/agents` can hold the built-in `agent_toolset_20260401` toolset alongside custom tools. The permission policy sits in a different place for each. The toolset nests it under `default_config.permission_policy` and switches single tools through `configs`. A custom tool carries `permission_policy` directly on its definition. Under `auto`, a call can pause for approval.

```json
"tools": [
  {
    "type": "agent_toolset_20260401",
    "default_config": { "permission_policy": { "type": "auto" } },
    "configs": [
      { "name": "web_fetch", "enabled": false },
      { "name": "web_search", "enabled": false }
    ]
  },
  {
    "type": "custom",
    "name": "run_linter",
    "description": "Run the project linter on a file",
    "input_schema": {
      "type": "object",
      "properties": { "file_path": { "type": "string" } },
      "required": ["file_path"]
    },
    "permission_policy": { "type": "auto" }
  }
]
```